**Q: I break out of my PHP event loop whenever a Managed Agents session goes idle, since idle means done. Sometimes the task is left half finished, though. What am I missing?**

Idle does not always mean finished. A `session.status_idle` event carries a stop reason, read in the PHP SDK as `$event->stopReason->type`. When that value is `requires_action`, the session is waiting on your client, for example to allow or deny a paused tool call, and the loop has to keep streaming. Break only for other stop reasons:

```php
// requires_action: waiting on you, keep streaming
if ($event->type === 'session.status_idle' && $event->stopReason->type !== 'requires_action') {
    break;
}
```

This check belongs in the `foreach` over the Claude Managed Agents stream from the beta `sessions->events->streamStream()` method. Answer each paused call when its own tool-use event arrives.